**Mutual TLS connection sequence in Claude Desktop on 3P**

Mutual TLS, where a remote server in `managedMcpServers` requires a TLS client certificate, works in two attempts. Claude Desktop first connects without a certificate each time. It connects again with the certificate if the server rejects the TLS handshake, resets the connection, or answers with HTTP 400, 403, 495, or 496. After any other answer, such as HTTP 401, Claude Desktop doesn't present the certificate. The first attempts appear as refused connections in the server's log.